The `include_inherited` argument changes which settings a Claude Tag Terraform data source reads. It is available on the data sources for one channel (`anthropic_beta_claude_tag_slack_channel`) and one workspace (`anthropic_beta_claude_tag_slack_workspace`).

```hcl
include_inherited = true
```

With this line, the data source returns the settings that apply after inheritance, in place of the ones stored on that channel or workspace. The Claude Tag API is in beta, and only Claude Enterprise organizations have access to it.